# Code review: a stream handler for the beta Claude Messages API

The Python handler below consumes parsed stream events from `POST /v1/messages`. The helpers `show` and `run_tool` belong to the application.

```python
for event in events:
    if event["type"] == "content_block_start":
        blocks[event["index"]] = event["content_block"]
    elif event["type"] == "content_block_delta":
        show(event["delta"])
    elif event["type"] == "content_block_stop":
        run_tool(blocks[event["index"]])
```

**Blocking: tools run without a completeness check.** `content_block_stop` may carry the optional boolean `incomplete`. It is `true` when the block was left out of `content` because the response stopped, or a fallback model took over, before the block finished. An incomplete `tool_use` block must never be run, and the input of an incomplete `tool_use`, `server_tool_use` or `mcp_tool_use` block must not be parsed. A value of `false` confirms that the block is in `content`.

**Blocking: `index` is treated as unique.** A `fallback` block that follows an incomplete block has the same `index`, so this dictionary entry gets overwritten. Discard the incomplete block deliberately when its stop event arrives.

**Blocking: late errors are missed.** After the stream starts, the HTTP status is already 200, and a later error travels inside the stream with no status of its own. Identify it by `error.details.error_code`, or by `error.type` when no code exists.

**Suggestion: look at `replayed`.** This optional boolean on `content_block_delta` is `true` when the response that returned the token already showed this output. The `show` call ignores it and could display the same output twice.

**Suggestion: cover all six event types.** The handler addresses the three indexed block events but skips `message_start`, `message_delta` and `message_stop`.